**Q: Claude Team plan. "Anyone with the link" is grayed out on my artifact. Why?**

On Team and Enterprise plans, that choice works only in two cases: your organization's External sharing setting is on, or an Owner has allowed that particular artifact. Ask an Owner or Primary Owner if it's grayed out for you.

The full set of **Who has access** choices on these plans is "Only people invited," "Anyone at [your organization's name]," and "Anyone with the link." You'll see "Only you" while you haven't added anyone to the artifact. If your audience is all coworkers, the organization-wide choice or adding them individually may cover what you need.